A portfolio manager skims a dozen analyst emails on the train and often stops after the first few lines. She wants each one to open with its single most important point. The morning-note skill, in the earnings-reviewer plugin of Anthropic's anthropics/financial-services repository, builds that into its template with a first section named Top Call:

```
**Top Call: [Headline — the one thing PMs need to hear]**
- 2-3 sentences on the key development and why it matters
- Stock impact: price target, rating reiteration/change
```

PMs are portfolio managers. The headline carries one message. Beneath it, Claude writes 2-3 sentences that explain the key development and its significance, and then states the stock impact, covering the price target and whether the rating is reiterated or changed.